**Q: I've built agent systems for a while, and I assume the Anthropic and Augment Code webinar on remote agents stays conceptual, with nothing on infrastructure or real prompts. Fair?**

Not according to its description. "Scaling development with remote agents," the on-demand webinar from Augment Code and Anthropic, says that it goes beyond theory to show the actual implementation, prompts and infrastructure behind end-to-end task completion. Its technical architecture topic offers a behind-the-scenes look at the infrastructure and technical challenges of building remote agents (AI agents running in the cloud) at scale. Its practical implementation topic shows actual prompts, techniques and workflows that, in the webinar's words, "work in production environments, not toy examples."